Reviewing a colleague's pull request, Daniel, a finance systems engineer, sees two add-ons attached to a budgeting agent. One is named with a short word and the other with a long prefixed string, and he suspects a typo.

Both forms are expected in the `anthropic_beta_agent` resource, which the Anthropic Terraform provider (currently a public beta) uses for a Claude Managed Agents agent. Its `skills` list sets the skills available to the agent, and the meaning of `skill_id` depends on the block around it. In `skills.anthropic`, `skill_id` is the identifier of an Anthropic skill, for example "xlsx". In `skills.custom`, `skill_id` is the tagged ID of a custom skill, a value like "skill_01XJ5...". Daniel therefore checks that each value sits in the matching block: the Anthropic identifier under `anthropic` and the tagged ID under `custom`.